**Which hours may reach a quote**

Closed-job actuals matching to within 1% are displayed as `probable_standard` and cannot outrank an estimate derived from geometry. That estimate has its own condition: while its status is `draft`, its hours need the estimator's approval during the run, noted on the internal sheet. When the only routing belongs to an older revision, it appears as superseded and the next source on the hours ladder is used. Plant context values tagged `assumed` are applied with a label and cited as variance drivers when they explain more of a gap than the threshold. Anthropic's Claude for Manufacturing plugin sets these rules in its `quote-build` skill.